**When none of the root review instructions are applied**

A check run saying that the instructions weren't applied can come from too many links. Once the root `REVIEW.md` and its included files together hold more than 64 counted Markdown links, Claude Code's Code Review discards the entire root file for that review, which costs more than losing the includes alone. When tallying, ignore `http`, `https`, and `mailto` addresses, `#` anchors, and anything in a skill file (`SKILL.md`), then trim the remaining links to 64 or fewer.